**How to redistribute imageio or imageio-ffmpeg under the BSD 2-Clause License**

These steps follow the license text reproduced in THIRD_PARTY_NOTICES.md, the file in the GitHub repository anthropics/skills that attributes third-party software the product may contain and groups it by license.

1. **Identify the component and its copyright notice.** Two components sit under the BSD 2-Clause heading. For imageio 2.37.0 the notice reads "Copyright (c) 2014-2022, imageio developers". For imageio-ffmpeg 0.6.0 it reads "Copyright (c) 2019-2025, imageio".

2. **Note what is permitted.** Redistribution and use are allowed in source and binary forms, with or without modification, provided the two conditions below are met.

3. **When shipping source code, keep three things in it.** The redistribution must retain the copyright notice, the list of conditions and the disclaimer.

4. **When shipping a binary, reproduce the same three things.** They go in the documentation and/or other materials provided with the distribution.

5. **Read the disclaimer that travels with the software.** The copyright holders and contributors provide it "AS IS". Express and implied warranties are disclaimed, including the implied warranties of merchantability and fitness for a particular purpose. The license also says the copyright holder and contributors are not liable for direct, indirect, incidental, special, exemplary or consequential damages arising out of use of the software, and this holds even if they were advised that such damage was possible.